**Two lists that can block an Agent Proxy's outbound address**

An environment's address list and an organization's IP allowlist are separate, and either can shut out Claude Code's self-hosted Agent Proxy. The organization's IP allowlist needs the proxy's outbound address when the message mentions an IP address outside the `allowed range`. The environment's list needs it when the message says that the environment doesn't allow the address, and the organization admin who set that list is the person to ask. Both messages show up on the `API:` line of `claude self-hosted-agent-proxy doctor`.